A pull request for a furniture marketplace's internal event importer contains two shortcuts. It asks for 20,000 Claude organization events in one call, and it splits the pagination marker on the underscore, hoping to compute the next one locally.

Both conflict with how the Compliance API's Activity Feed works. The `limit` parameter has a maximum of 5,000 for each page, so larger pulls take several requests. Cursor values, the markers that responses return as `first_id` and `last_id`, are opaque strings that must not be parsed. The client stores one whole and sends it back unchanged:

```bash
curl --fail-with-body -sS -G \
  "https://api.anthropic.com/v1/compliance/activities" \
  -H "x-api-key: $ANTHROPIC_COMPLIANCE_ACCESS_KEY" \
  -H "anthropic-version: 2026-10-21" \
  --data-urlencode "limit=5000" \
  --data-urlencode "before_id=activity_01DeFgHjKmNpQrStUvWxYzAb"
```

Here `before_id` holds the `first_id` from a previous response. The reviewer asks for `limit=5000`, a loop that runs until `has_more` is `false`, and removal of the string splitting.